**Q: Should `claude-opus-5-5` go first in the `BetaRefusalFallbackMiddleware` list, since it's my main model? Python SDK.**

No. The list holds the fallback models, the ones to try after a refusal. Your primary model stays in the `model` argument of `client.beta.messages.create(...)`. To switch on client-side fallback, the beta feature in which the Claude SDK retries a refused request for you, put the middleware in the `middleware` list of the `Anthropic` constructor and hand it a list of dicts, each with a `model` key:

```python
from anthropic import Anthropic, BetaRefusalFallbackMiddleware

client = Anthropic(
    middleware=[BetaRefusalFallbackMiddleware([{"model": "claude-opus-4-8"}])],
)

response = client.beta.messages.create(
    model="claude-opus-5-5",
    max_tokens=1024,
    messages=[{"role": "user", "content": "How do I prevent buffer overflows in C?"}],
)
print("Served by", response.model)
```

Here `claude-opus-5-5` gets the request first, and `claude-opus-4-8` gets it if that model declines. The middleware handles the SDK's beta Messages methods, which is why the call goes through `client.beta`.